Returning from a breakout room to the main session is something the meeting host can switch off, so the Zoom plugin's breakout rooms example for the Zoom Windows Meeting SDK checks for permission before an attendee tries to leave. The check is `IsCanReturnMainSession()` on the Attendee role's `IBOAttendee` interface; a false result is logged as "Cannot return to main session (disabled by host)". Once the check passes, the participant exits with `LeaveBo()`.

```cpp
if (attendee->IsCanReturnMainSession()) {
    bool success = attendee->LeaveBo();
}
```